A developer who wants to give Claude a compact guide to the Claude API can use the page at https://platform.claude.com/docs/en/claude_api_primer. The guide there is concise and was prepared for the model to ingest, that is, to read as input. Its title in the Claude Platform documentation is "API primer for Claude ingestion".